Claude Cowork is a version of Claude that works with a person's own files and applications. Anthropic's product guide lists three things it does: it reads and writes files on the user's computer, it uses the work apps the user has connected, and it runs multi-step tasks on the user's behalf. Its file access covers both directions, so it can take in existing material and also write files.